A contract-drafting tool runs on `claude-opus-5-6`, and its team has already tested its prompts on `claude-opus-4-8`. When a request is declined, they want that particular model to take over. Their first attempt, assigning a bare `[...]` list to `Fallbacks` on the request, fails to compile.

What they want is the array form of server-side refusal fallback, which names the fallback models explicitly. It uses the same beta as the `"default"` form, `server-side-fallback-2026-07-01`. In the Anthropic C# SDK the list must be wrapped in `new(...)` on the `client.Beta.Messages` request:

```csharp
Fallbacks = new([new("claude-opus-4-8")]),
Betas = ["server-side-fallback-2026-07-01"],
```

The outer `new(...)` is what fixes the compile error. This beta feature is documented only for the Claude API and Claude Models on Google Cloud (Anthropic managed).